Access to resources that others lack, an uncommon blend of skills, data or reagents that are proprietary, and a chance to move first are four possible sources of a scientist's edge. Checking for them helps identify which part of a research project to hold constant while the rest stays open. This list sits under the competitive-advantage question in Phase 5 of the Parameter Fixation Strategy reference, a file in the scientific-problem-selection skill of Anthropic's bio-research plugin.